`telemetry.log` is one of the Claude Code events that the `sec-default` security mod hooks, and the hook has a cost. Beside another plugin's hook on that event, a session raises its event records through the hook chain even when no collector is set up. The exception is a session in which only the copy of `sec-default` built into Claude Code and the built-in telemetry plugin hook it: with no collector, such a session skips that chain.